**I'm new to Claude Managed Agents on Amazon Bedrock. What kinds of things can I put in an agent's tools array?**

Four kinds of tool configuration are accepted. In the beta API, an entry in the tools array has the union type `BetaManagedAgentsBedrockAgentToolParams`, meaning that it can be any one of these:

- the agent toolset, `BetaManagedAgentsAgentToolset20260401Params`
- an MCP toolset, `BetaManagedAgentsMCPToolsetParams`
- a custom tool, `BetaManagedAgentsCustomToolParams`
- the memory toolset, `BetaManagedAgentsMemoryToolset20261030Params`

API responses on Amazon Bedrock use the matching union `BetaManagedAgentsBedrockAgentTool`. Its four members have the same names without the `Params` suffix: `BetaManagedAgentsAgentToolset20260401`, `BetaManagedAgentsMCPToolset`, `BetaManagedAgentsCustomTool` and `BetaManagedAgentsMemoryToolset20261030`.